"Free win" is the label for a Claude API cost lever that lowers spend with no loss of output quality: prompt caching, input-token hygiene, loop hygiene, output-token hygiene and batch processing. The other class, tradeoffs, covers budgets, effort, model choice and multi-model architectures, each of which exchanges cost for intelligence. Free wins are worked first. Tradeoffs wait until the end, because each one changes what the model can do and overshooting costs quality.